Suppose users of a Claude API assistant step away between turns for stretches far below sixty minutes. The 1-hour prompt cache duration would cover those pauses, but its writes are billed at 2x base input. A cheaper route may exist, especially on models with the lowest cache-read rates: keeping the cache alive during the pause with a request that allows no output tokens. This technique is the keep-alive request, sent with `max_tokens: 0`.